**Q: We have IP allowlisting turned on for Claude, and our traffic leaves through a proxy. Is there any host I need to treat specially for Claude Desktop?**

Yes: `bridge.claudeusercontent.com`. Route it through the same proxy egress that carries `claude.ai` and `api.anthropic.com`. Anthropic checks connections to that host against your organization's IP allowlist by the address they arrive from.

If you can't route it that way, there is a fallback: add the egress address that your proxy uses for that host to your IP allowlist. Do this only when the address is dedicated to your organization. A shared proxy egress range would also admit the proxy vendor's other customers, so it shouldn't go on your allowlist.